A newly hired in-house attorney at a software firm asks a quick question while checking an offer: will the non-compete hold up where this engineer lives, and does the salary make the role exempt? She expects an instant answer.

Under the `/hiring-review` skill in the employment-legal plugin of Anthropic's claude-for-legal repository, Claude is told not to state restrictive-covenant or exemption rules from memory. Restrictive covenants include non-competes, and exemption rules decide whether a role is exempt or non-exempt. Every jurisdiction-specific call is to be "based on researched, cited sources verified for currency."

The skill's output note gives the background: covenant enforceability and exemption thresholds vary materially by state and locality, and several have shifted recently. These rules are researched per hire, not stored. Her review therefore carries an enforceability call with pinpoint cites and a currency note, and a classification grounded in researched thresholds and the duties test.